Each time a new model comes out, Samuel, who runs customer support for a furniture maker, emails his agents about which model to pick. He would like new conversations to keep starting on the one his team has settled on.

Claude Enterprise offers an organization default model for this. Without one, new conversations follow Anthropic's default, which updates as models are released and retired. An organization default holds through model releases until someone changes it.

It can be set by an Owner, a Primary Owner, or a custom role with the Identity & Access permission. Samuel holds none of these, so he asks the company's Owner to choose the default. It applies across the organization, and members can still switch models in their own conversations.